**How to find and stop a running statement with the Amazon Redshift Data API**

These steps follow the reference in the `redshift-api` skill, part of the redshift plugin in Anthropic's claude-tag-plugins repository. Every call is a `POST /` whose `X-Amz-Target` header names the action, as in `RedshiftData.ListStatements`.

1. List the statements that are executing. Ask for the status explicitly, because `ListStatements` returns only finished statements when `Status` is left out. The accepted values are `SUBMITTED`, `PICKED`, `STARTED`, `FINISHED`, `FAILED`, `ABORTED` and `ALL`.

```json
{"StatementName": "lookup", "Status": "STARTED", "RoleLevel": true, "MaxResults": 50, "Database": "dev", "ClusterIdentifier": "my-cluster"}
```

2. Read the filters correctly. `StatementName` is a case-sensitive prefix, so `lookup` matches a statement named `lookup-t`. `MaxResults` takes 0 to 100, and `NextToken` fetches the next page.

3. Decide whose statements you want to see. `RoleLevel` is `true` by default, which covers statements from any session that assumed the same IAM role. Setting it to `false` narrows the list to your current IAM session.

4. Send the statement's `Id` to `CancelStatement`.

```json
{"Id": "..."}
```

The reply is `{"Status": true}`.

5. Confirm the outcome. Cancellation is best-effort, and a `true` reply does not prove that the query stopped. Call `DescribeStatement` with the same `Id` and check its `Status`.

Pace these calls against the API's rate limits, which cannot be adjusted. `DescribeStatement` allows 100 TPS, `ExecuteStatement` 30, and `GetStatementResult` and `BatchExecuteStatement` 20 each. Every other action, including `ListStatements` and `CancelStatement`, allows 3 TPS.